**Q: I've written plenty of team updates, and my guess is that the Brand Voice plugin's Slack example keeps things casual without getting peppy. Is that how it's set?**

That's right. The before/after examples in the brand-voice-enforcement skill, from Tribe AI's Brand Voice plugin, give the internal Slack message two tone settings. Formality is LOW, which the annotation ties to contractions, short sentences and the phrase "tag me". Energy is MEDIUM, defined there as informative without being overly enthusiastic. The sample message, written for a fictional B2B SaaS company, opens with "Heads up", lists two updates to the brand guidelines and ends with "Questions? Tag me." For comparison, the LinkedIn post in the same set of examples runs at formality LOW-MEDIUM and energy HIGH.